**Q: Our team wants a Claude Code hook that validates in CI but stays out of the way on laptops. How would we do that?**

Have the script inspect its environment. The hook-development reference in Anthropic's plugin-dev toolkit calls this conditional hook execution. Its example prints `{"continue": true}` and exits 0 when `$CI` is empty, so the validation runs only in CI:

```bash
#!/bin/bash
# Only run in CI environment
if [ -z "$CI" ]; then
  echo '{"continue": true}' # Skip in non-CI
  exit 0
fi

# Run validation logic in CI
input=$(cat)
# ... validation code ...
```

A second example exits 0 early when `$USER` is `admin`, skipping detailed checks for that user while others get full validation. The listed use cases are CI versus local differences, project-specific validation and user-specific rules.